An `mcpdo` session follows a connect, work, disconnect pattern. `mcpdo` is the experimental Model Context Protocol (MCP) client in `@modelcontextprotocol/inspector`, and a typical run looks like this:

```bash
mcpdo servers/list
mcpdo connect my-server
mcpdo @my-server tools/list
mcpdo @my-server tools/call echo message:=hi
mcpdo @my-server resources/read file:///tmp/notes.txt
mcpdo connections/list
mcpdo disconnect my-server
```

The first command shows the catalog entries that can be connected, and `connect` opens one. The `@my-server` commands reuse that connection, `connections/list` shows what is open, and `disconnect` closes it.